**What happens at the moment a Linked billing cap is crossed**

The spend cap in the Linked billing beta (Claude Platform) limits an app's monthly billing to a customer, and crossing it plays out in two stages. First, the crossing request is served and any requests in progress complete, so the total can land above the cap, further above when concurrency is high. Then refusals begin. They continue until 00:00 UTC on the first day of the following month, or end sooner if the customer raises or removes the cap.